**Q: What happens when my desktop backend throws inside a computer tool? Is it fine to let the exception bubble up?**

The run survives it, but watch what the message says. When a tool of the Anthropic Python SDK's beta computer toolset (`computer_toolset_20260801`) raises `ToolError`, from `anthropic.tools`, or any other exception, the model reads its text unredacted and the run continues. An exception's message can carry screen content, a host name or a session token, so keep error text to fixed phrases.

```py
from anthropic.tools import ToolError

def type(self, context, input) -> None:
    try:
        self.backend.type(input.text)
    except Exception:
        raise ToolError("Typing failed.")
```

The exception to this rule is `ToolsetUsageError`, a mistake in your code or options, which propagates and stops the run.